A region name that matches `us-gov-*` changes which Amazon Bedrock hosts Claude Desktop on third-party (3P) uses. In these AWS GovCloud regions, the app switches away from the standard Bedrock inference and control plane hosts on its own. Firewall rules for such a deployment should allow the FIPS endpoints that it uses instead, namely `bedrock-fips.<region>.amazonaws.com` and `bedrock-runtime-fips.<region>.amazonaws.com`.